**JWKS caching in `discovery` and `explicit_url` modes**

JWKS caching applies to Workload Identity Federation issuers on Claude Platform that use `discovery` or `explicit_url`, the modes where Anthropic fetches the issuer's public key set. Tokens signed with a newly published key might fail with a signature error for up to 1 minute until the cache refreshes. Two habits avoid this: add a new key to the JWKS at least 15 minutes before signing with it, and leave the replaced key in place until its tokens have expired.